Anthropic's January 21, 2026 article "Eight trends defining how software gets built in 2026" described the software development lifecycle as undergoing one of its most significant changes since the graphical user interface. The change it pointed to was in the engineer's job. According to the article, engineers are shifting from writing code to coordinating agents that write code, and they are focusing their own expertise on architecture, system design and strategic decisions.